List Deployment Runs is a beta Managed Agents endpoint of the Claude API that returns deployment runs, the records written when a deployment is triggered by its cron schedule or started manually. It is called with a GET request to `https://api.anthropic.com/v1/deployment_runs`. The basic call has no request body and no query parameters. All of the query parameters, such as `deployment_id`, `has_error` and `trigger_type`, are optional filters or paging controls.

```bash
curl https://api.anthropic.com/v1/deployment_runs \
    -H 'anthropic-version: 2026-10-21' \
    -H 'anthropic-beta: managed-agents-2026-04-01' \
    -H "Authorization: Bearer $ANTHROPIC_API_KEY"
```